**Community Moderator duties in the MCP project**

Community Moderators in the Model Context Protocol (MCP) project watch community channels, including Discord and GitHub Discussions, for Code of Conduct violations. They triage and respond to reports, and they escalate serious or complex incidents to Core Maintainers, the project-wide technical leadership. Moderators coordinate with one another to keep enforcement consistent, record their moderation actions and keep incident details confidential. A moderator who is party to an incident must recuse, and that incident goes directly to Core Maintainers.